A help desk technician, Ines, has a ticket saying that Claude Code reports "proxy refused the connection" when Claude reads an artifact. She needs to learn whether the user's whole proxy setup is broken or only the artifact host is affected.

She starts by checking the address and credentials in the proxy variable, such as `HTTPS_PROXY`. Then, from the same shell the user starts Claude Code in, she runs a probe with the company's proxy URL in place of the example:

```bash
curl -x http://proxy.example.com:8080 -I https://api.anthropic.com
```

On Windows PowerShell the command is `curl.exe`. A probe that fails in the same way means the proxy setup has to be repaired first. A probe that succeeds narrows things down: the proxy's refusal applies specifically to the artifact host, `*.frame.claudeusercontent.com`.